To keep stored conversations small, Aisha's inventory agent trims Claude's reasoning text and drops a long unreadable string before sending the history back along with tool results.

Both edits break a rule of the Claude Messages API. With extended thinking, a response can include `thinking` blocks. Each holds the text of Claude's thinking process in `thinking` and a `signature`, an opaque value used to verify that Claude generated the block when it is passed back. The signature should not be interpreted or parsed.

Passing thinking blocks back is required when using tools with extended thinking, and they must go back exactly as received, `signature` intact. Aisha can meet this by appending the response's whole `content` array as the assistant turn. In Python, on the parsed JSON response:

```python
messages.append({"role": "assistant", "content": response["content"]})
```